**What happens after a file's `expires_at` in the Claude API**

Once the `expires_at` of a file is in the past, its content can no longer be retrieved. A GET request to `/v1/files/{file_id}/content`, the Claude API's Download File method, then receives HTTP status 404. Among the specific codes listed for this method, the only one paired with 404 is `file_expired`, and the caller reads it from `error.details.error_code`.